**`SCANVI.from_scvi_model`**

`scvi.model.SCANVI.from_scvi_model` initializes a scANVI model from an scVI model that has already been trained. In the label transfer workflow of the scvi-tools skill, in Anthropic's bio-research plugin, it receives the trained reference model `scvi_ref`, the labels key `"cell_type"` and the unlabeled category `"Unknown"`. The resulting scANVI model is trained with `max_epochs=50` and saved with `.save()` for later use.

```python
scanvi_ref = scvi.model.SCANVI.from_scvi_model(
    scvi_ref,
    labels_key="cell_type",
    unlabeled_category="Unknown"
)
scanvi_ref.train(max_epochs=50)
scanvi_ref.save("scanvi_reference_model/")
```